Halfway through setting up a cost-reporting job for a pet-insurance quote tool, a developer closed the browser tab before copying the new secret. He needs to redo it properly.

The full secret of a Console Admin API key is shown only once. With the admin role in the Claude Console organization, he creates a key this way:

1. Sign in to the Claude Console and open the Admin keys page, `platform.claude.com/keys/admin-keys`.
2. Click **Create admin key**, name the key, select a key expiration, and click **Add**.
3. Copy the secret, which starts with `sk-ant-admin01-`, and store it in a secrets manager.

A key that must read the Activity Feed needs the Compliance API enabled beforehand. A key created while the Safety Cases API is available to the organization can also read and respond to its Safety Cases, and that access can't be left out.